`Tool names must be unique` is a 400 `invalid_request_error` from the Claude Messages API. It appears when two entries in the request's `tools` list have the same name. With async tools, one example is a custom tool named `wait` declared next to the wait tool, whose name is always `wait`. Give every custom tool a name of its own, and when one gets a new name, update its earlier calls in `messages` to match.